**I'm the admin setting up GitHub Enterprise for our Claude Code cloud sessions. Does the Test connection button check the path that cloud sessions really use?**

It has since Claude Code 2.1.314. Released on October 30, 2026, that version improved Test connection for GitHub Enterprise in admin settings by adding a second test, which connects the same way cloud sessions connect. When that second test fails, Test connection warns you. A warning from it means the connection made in the manner of a cloud session did not succeed.